# Roadmap Meeting Minutes: How Long Do We Stay on Claude Fable 5?

**Agenda item 1: the calendar.** Dana reported that Claude Fable 5 is marked "Active (legacy)". It was released on June 9, 2026, and retirement will come no sooner than June 9, 2027, a year after release. Omar noted that this date is an earliest bound and should be recorded as "not sooner than".

**Agenda item 2: the recommended path.** Claude Fable 5 remains available, but Claude Fable 5.2 is the current Fable model and Anthropic advises considering a migration to it. The group agreed to test it first.

**Agenda item 3: budget.** Per million tokens of input / output, Claude Fable 5 costs $10 / $50. Every model on the shortlist has a lower base price: Claude Fable 5.2 at $8 / $40, Opus 5.6 at $4 / $20, Sonnet 5.6 at $2 / $10, and Haiku 5.5 from $0.10 / $0.50. Dana added that Batch API requests halve input and output prices.

**Agenda item 4: freshness.** Our product answers questions about recent software releases. The reliable knowledge cutoff, meaning the date through which knowledge is most extensive and reliable, is January 2026 for Claude Fable 5, and its training data ends that month too. Claude Fable 5.2 and Haiku 5.5 extend to June 2026. Claude Opus 5.6 and Sonnet 5.6 extend to October 2026.

**Agenda item 5: a fair comparison.** Our Claude API calls omit the effort parameter. It defaults to `high` on Claude Fable 5 and Fable 5.2, and to `medium` on Claude Opus 5.6, Sonnet 5.6 and Haiku 5.5. A model listed with no default does not support the parameter.

**Action:** Omar will set effort explicitly in the test runs.